A prompt reading `Trust <directory>? [y/N]`, preceded by a description of what trust turns on, means that you launched Remote Control for Claude Code in a directory not yet marked as trusted. Reply `y` and the decision is remembered, unless the directory is your home directory, which is excluded from saving. The prompt comes from `claude remote-control`, which asks before starting so long as its standard input and output are attached to a terminal.